**Ugh, validation put a "Policy hold" on my Claude plugin. That means it's rejected, doesn't it? And if a reviewer clears it once, am I done with it?**

A hold is not a rejection. In the Claude plugin directory's validation report, **Policy hold** marks a finding whose result is "Held for a reviewer." You can still submit the plugin, and an Anthropic reviewer then reads the held version before it can go live. On your second question, don't count on seeing it only once. The scan that runs after submission, on each new commit the directory picks up from the branch or tag it follows, can raise the same hold again on each new version.